**Q: Do I have to bring my own encryption key for Enterprise Frontier Safeguards? I thought I'd attach one as a test and detach it later.**

You don't have to, and that test won't work. Among the setup steps for Enterprise Frontier Safeguards (EFS, in beta) on Claude Platform on AWS, a customer-managed key is the only optional one, and attaching it is permanent. There is no detaching afterward.

Two side effects come with it. Attaching the key can permanently turn on Access Transparency, the feature that records Anthropic personnel access to the data it covers. It also turns off some features, so review what changes with a key before you attach one to a workspace.